**Our platform lead owns the Claude Code managed settings. I figured that means she also controls which models Claude Code is allowed to use in our Claude Enterprise org. Right?**

Only partly. Claude Code's managed settings, the configuration that sets which files, commands and network destinations Claude Code can reach, can also pin Claude Code's default model. The list of models available to Claude Code is a separate matter. It stays governed on the Models page in your Claude Enterprise organization settings. Your platform lead can use managed settings to choose the model Claude Code starts on, but to change which models it can use, someone has to make that change on the Models page.